**Agent Battle: A Competition on Claude Managed Agents**

Agent Battle, subtitled "Claude plays Minecraft," is a 45-minute hands-on workshop on Claude Managed Agents. Its files sit in the `agent-battle` directory of `anthropics/cwc-workshops`, the repository that holds materials from Anthropic-run Code with Claude workshops. The project is a workshop demo: it is not maintained and does not accept contributions. Security issues go to security@anthropic.com, and Anthropic does not commit to fixes or timelines.

The work is divided between the participant and Anthropic's cloud. The participant configures an agent by choosing its model, system prompt, skills and MCP (Model Context Protocol) tools. Anthropic's cloud then runs that agent, which drives a Minecraft bot on the participant's own machine over MCP. The link between the two begins on the local side. The bot connects outbound to the event server, and the cloud agent reaches it through that connection, so no tunnels are created and nothing on the participant's machine is exposed to the internet.

Ranking follows three rules: the most diamonds wins, the fewest tokens breaks ties, and only the best single run counts.

According to the workshop README, finding diamonds at all is not the hard part. The bot begins at y=-40 carrying an iron pickaxe and spare materials, and the README says that Claude, with no model version named, gets diamonds even with an empty `system` prompt because it knows Minecraft. The contest is therefore about efficiency, meaning more diamonds per token in a 5-minute run. The README lists three weaknesses of the default agent: it chats too much, it polls state redundantly, and it does not relocate after veins. A tuned `system` prompt fixes them.